Why would two different fields share a name? Adaeze, a platform engineer at a game studio, is tracing where Claude's reply behaviour in a Slack channel comes from. She suspects a parent channel, and she sees a field there with the same name as the one for the channel itself.

In the public-beta Anthropic Terraform provider, the `anthropic_beta_claude_tag_slack_channel` data source reads a Slack channel set up for Claude Tag, and `sources` names the settings level each value comes from. Both `sources.model.slack_parent_channel` and `sources.reply_mode.slack_parent_channel` hold a read-only string called `slack_channel_id`. At that level it is the parent channel's identifier, starting with `slch_`. Under `slack_channel`, the same name holds the channel's own identifier, also starting with `slch_`. Since the name and prefix match, the enclosing level tells Adaeze which channel is meant, and she reads `sources.reply_mode.slack_parent_channel.slack_channel_id` for the parent.